# Owner's checklist for February 1, 2027: the move to unified Claude

On February 1, 2027, Claude Team organizations lose the separate chat and Cowork experience and move to the unified Claude experience, where a single chat continues in a cloud environment whenever it needs to run code or work with files. Organizations with zero data retention are not subject to this date.

1. **Switch early.** Anthropic recommends turning on Chat and Cowork unified before the deadline if it is off. The separate experience is planned to receive new model launches but no other new features, which are planned only for the unified experience.
2. **Expect code execution to be on.** Cloud code execution and file creation is on from that date, even for organizations that saved it as off.
3. **Set the limits that remain.** Owners can still restrict network access, connectors, scheduled tasks, and Computer access. For network access, open Organization settings > Capabilities > Code execution and set Allow network egress, which decides where code in the cloud environment can connect. The choices are off, package managers only, a custom list of domains, and all domains.
4. **Have users export local tasks.** Before the date, each user should type "/export" in every Cowork task on their computer that they want to keep.
5. **Explain how deletion works.** Removing a chat in the unified experience also removes the cloud sessions Claude started in it and their transcripts. Cowork cloud sessions that a member started directly, scheduled tasks with their runs, and Cowork history on a member's computer are not removed with the chat. Warn members about one case: when a Cowork task was continued in a chat, deleting the chat can delete the task too.